# Binary and time-to-event endpoints compared in the clinical-trial-protocol skill

Step 4 of the clinical-trial-protocol skill, part of Anthropic's life-sciences repository, handles a binary primary endpoint and a time-to-event primary endpoint differently when it estimates how many participants a trial needs.

| | Binary endpoint | Time-to-event endpoint |
|---|---|---|
| Calculator support | A user prompt gathers the inputs for `scripts/sample_size_calculator.py` | The skill notes that the calculator may not support it |
| What Claude is told to do | Ask for the expected control proportion, the expected treatment proportion, and superiority or non-inferiority | Use a pattern-based approach from similar trials found in the skill's Phase 1 |
| Extra requirement | Each proportion is entered as a number from 0 to 1 | A disclaimer must be added |

On the binary side, a 60% success rate in control is typed as 0.60 and a 75% rate in treatment as 0.75. The prompt also lists three optional parameters with defaults: alpha, the Type I error rate, at 0.05; power at 0.80; and an expected dropout rate of 0.15. Continuous endpoints carry identical defaults. The user is asked whether to customize them, and No is the default reply.

Before any sizing, the skill also has the design determined along two lines. A trial is either a randomized controlled trial (RCT) or single-arm, and it aims at either superiority or non-inferiority. A superiority trial sets out to show that the intervention is better than control, while a non-inferiority trial sets out to show that it is not worse than control. Superiority is the default choice. The calculator takes no non-inferiority margin, so the skill directs Claude not to run it for non-inferiority designs.